**Who looks after the derived images once we've layered our proxy's root certificate onto them? And does Anthropic's signature carry over?**

You do, and it doesn't. When you build Claude Enterprise MCP tunnel images (`tunnel-gateway`, `tunnel-client`) to add a TLS-intercepting forward proxy's certificate authority (CA), the results have no signature from Anthropic. The cosign verification therefore covers only the published images that your builds start from.

That is why the order matters: verify the published release first, keep its digests, and use those verified digests as the base for your builds. From then on, keeping the images that you built current is your responsibility.